Suppose a user opens a Claude chat with a very large first message and it proves too long to send. The material can be split into smaller chunks that are handled one at a time, or trimmed by summarizing or pulling out the key sections beforehand. Claude can also be asked first to identify which portions matter most, and beginning a new conversation is another option. These are the remedies for Claude's length limit error.